# Help desk questions: tasks behaving unexpectedly in Claude Desktop on 3P

In Claude Desktop on third-party (3P), a task is where Claude works with files and tools on the user's device, using a virtual machine that the app runs there. These questions come from devices where that virtual machine can't run.

**"My task starts on Windows, but every shell command Claude runs fails. Why?"**
Some Windows devices reveal the problem only when the virtual machine fails to start. On them, tasks start regardless of the Claude Desktop version, and the shell commands fail. Virtualization may be off in the firmware, or a security policy may be blocking the virtual machine.

**"Which Windows policy should we look at?"**
Check the **Log on as a service** user right. When an organization assigns it through Group Policy or MDM, the policy can prevent Claude's virtual machine from starting.

**"I sent a message from the home screen and got a Chat conversation."**
On other devices that can't run the virtual machine, versions before Claude Desktop 20.3155.0 run no tasks. If Unified Claude is on, the home screen message opens a Chat conversation instead. Version 20.3155.0 or later lets tasks run on such a device, without shell commands and without Word, Excel, PowerPoint or PDF creation.

**"We updated to 20.3155.0. Will my scheduled tasks catch up?"**
They will not make up the gap. Scheduled tasks that already exist on such a device start running at their next scheduled time, and the app skips whatever runs they missed before the update. A one-time task whose time has already passed gets turned off.